**Design note: a plan step and an apply step for a Claude Admin API tool in Python**

Our administration tool prints what it sees before it changes anything. That design requires sorting the Admin API calls that it makes into reads and writes. In the code, `client` is a default Python SDK client from a release of August 26, 2026 or later.

**Plan step (reads).** The tool starts with organization info, so the operator can confirm the target. That call maps to `GET /v1/organizations/me` and is made straight on `client.beta.organization`, with no sub-resource in between (`ant beta:organization retrieve` in the CLI). Next come API keys and rate limits.

```python
org = client.beta.organization

print(org.retrieve())
for key in org.api_keys.list():
    print(key)
for limit in org.workspaces.rate_limits.list(workspace_id):
    print(limit)
```

The workspace rate limit list takes the workspace's ID. When the operator asks for organization-wide figures, the tool calls `org.rate_limits.list(model=..., group_type=...)`, which takes `model` and `group_type` instead.

On API version `2026-10-21`, API key responses no longer include `workspace_id`, and no error reports the absence. The plan output therefore reads `scope`.

**Apply step (writes).** Two writes are in scope. The first is `org.api_keys.update`. The operations listed for `/v1/organizations/api_keys` are `list` and `update` (also on `ant beta:organization:api-keys`), so the tool offers those two for keys. The second write attaches a customer-managed encryption key (CMEK), known in the API as an external key. It is grouped with workspace changes, since the attachment is a workspace update that carries the key's `ekey_...` ID:

```python
org.workspaces.update("<workspace-id>", external_key_id="ekey_...")
```